A developer at a bookshop has rewritten the same prompt paragraph six times. His app calls Claude on Claude Platform to answer reader comments, and the drafts still don't sound like the owner.

The better move is to keep the description and add example replies to the prompt. A Claude Academy tutorial shows this with a coffee company whose replies should sound like Sam, its roaster. The prompt first said only: "Write two or three short sentences of plain text, signed Sam. Keep it friendly and down to earth." Claude's reply to a review about a split bag was friendly, but longer than Sam would write. The company kept that description and added four of Sam's replies, each with the review it answered. Claude's next reply sounded like Sam:

```text
A split bag is on us, and I'm sorry. Glad the Guji still tasted good once you gathered it up.
Sam
```